The daily renewal on a Claude Enterprise MCP tunnel is no early warning for a failed setup run. If setup fails while you replace a certificate authority (CA) that setup created and you move on anyway, the proxy goes on serving its current certificate until that certificate expires. The renewal reports the problem only once 30 days remain before that date. Correct the setup error and run setup again before taking the next step.